**`supports1m` and `prefer1m` on native 1M models in Claude Desktop on 3P**

`supports1m` and `prefer1m`, two optional fields of an `inferenceModels` entry in Claude Desktop on third-party (3P), are unnecessary for an ID recognized as a model with a native 1M context window. Setting them doesn't change the window a session assumes, so a plain string is sufficient:

```json
{
  "inferenceModels": ["us.anthropic.claude-opus-5"]
}
```

For Claude Desktop versions earlier than 2.19675.0, separate guidance covers the context window that a session assumes on an LLM gateway.